**Worked example: a question over financial statements with Citations**

Citations is the Anthropic API feature that has Claude reference the passages behind its answers. Among the example uses Anthropic gives for it is complex Q&A across a large corpus of documents, such as financial statements. This walkthrough follows one such request as Anthropic described the process on June 23, 2025, when the feature supported the new Claude 3.5 Sonnet and Claude 3.5 Haiku.

1. **Documents go in.** An analyst supplies several statements, some as PDF documents and some as plain text files, which are the two formats that the API processes, and asks a question about them with Citations enabled.
2. **The API chunks them.** Each document is divided into sentences. Had the analyst prepared custom chunks for the documents, those could be provided instead.
3. **The model receives everything together.** The chunks are passed along with the analyst's context and query.
4. **Claude answers.** After analyzing the query, it generates a response with precise citations, based on the chunks and context, for any claim derived from the statements. The cited text references the documents so as to minimize hallucinations, and each element of the response is traced to specific sections of the relevant texts.
5. **The request is billed.** Standard token-based pricing applies. Processing the statements may use additional input tokens, but output tokens that return the quoted text itself are not charged.

Anthropic's other two examples are document summarization, where each key point in a summary of something like a case file links to its original source, and customer support, where answers draw on multiple product manuals, FAQs and support tickets and cite the exact source.